Lovable serves several kinds of customers, according to Anthropic's case study on the company: non-technical founders, teams of all sizes, and large enterprises. The enterprises that Anthropic names are Microsoft, Uber, HubSpot and Zendesk. Lovable's product, which uses Claude, turns a plain-language description of an app into production-grade software that the user refines through conversation.